An escape-room company runs an in-game helper called "Hint Master" that nudges stuck players. The owner now wants two things: hints that give away less, and something that drafts the weekly staff rota. The developer is unsure whether that means one assistant or two.

Claude Managed Agents has a rule of thumb for this. An agent is a persisted, versioned configuration (model, system prompt, tools), and the test is whether the result would keep the same `name`. Subtler hints still come from Hint Master, so that change is an update with `POST /v1/agents/{id}`, and an extra tool for it would be one too. A rota writer serves a different purpose and nobody would call it Hint Master, so it becomes a new agent created with `POST /v1/agents`.